A property management company has Claude Opus 4.8 key maintenance tickets into a desktop system thousands of times a week. The agent relies on computer use, the capability for operating a computer's interface, and sends its images at 1080p. Margins are thin, so the developer is hunting for savings.

For particularly cost-sensitive workloads on Claude Opus 4.8, two cheaper resolutions still perform strongly: 720p and 1366×768. The ideal setting depends on the use case, so he should run his own ticket-entry tests at each size and compare the results.

Effort gives him a second lever. The effort parameter trades capability for faster speed and lower cost, and trying different effort settings can also help tune how the model behaves on these tasks.